A data analyst exported his settings in the terminal, then opened Claude Desktop to reach his agents. The server complains that a value he is sure he set is missing.

The message is `CLAUDE_ENVIRONMENT_ID is required`, from the TypeScript MCP server for Claude Managed Agents in anthropics/claude-quickstarts (`managed-agents/mcp-server-typescript`). It means the env block is missing from the Desktop config, because stdio servers, which run as local subprocesses, don't read the shell's environment. The values belong in the server's entry:

```json
"env": {
  "ANTHROPIC_API_KEY": "<your key>",
  "CLAUDE_ENVIRONMENT_ID": "<from step 1>"
}
```

The ID is the one created with `ant beta:environments create` during setup. With Claude Code, the thing to check is the `--env-file` path in the registration:

```bash
claude mcp add managed-agents -- bun --env-file="$PWD/.env" run "$PWD/src/server.ts"
```